Benedict runs a help-center assistant on Google Cloud. His Java code glues snippets from the company's knowledge base into plain text, builds a whole new client whenever one setting differs, and is tied to a single Vertex region.

Anthropic Java SDK 2.2.0, released 2025-07-18, brought features for each of these habits. It added support for Search Result Content Blocks, a content block type for search results. On the client, it added a `withOptions` method and implemented per-endpoint base URL support. For Vertex, it added support for the global region endpoint. Version 2.4.0 (2025-08-08) later listed search result content blocks again among its API features. For the `withOptions` method, per-endpoint base URLs and the Vertex global region endpoint, 2.2.0 is the release Benedict needs.